**`get_email_thread` and `delete_email_thread`**

In the Zoom Mail API, `get_email_thread` retrieves a specified email thread and `delete_email_thread` deletes an existing one. They share a path that ends in `{threadId}`, the placeholder for the thread being addressed, and are told apart by method: `GET` for the first, `DELETE` for the second. Both appear under the Threads tag of the Mail reference in the Zoom plugin (anthropics/knowledge-work-plugins).

```
GET    /emails/mailboxes/{email}/threads/{threadId}   # get_email_thread
DELETE /emails/mailboxes/{email}/threads/{threadId}   # delete_email_thread
```